**Q: Claude usage report grouped by team. One row has `rbac_group_id: null`. What is it?**

That is the unassigned row. When you call `GET /v1/organizations/analytics/usage` (Get Token Usage By Dimension, a beta endpoint of the Claude API) with `group_by[]=rbac_group_id`, a null ID marks the single row for users who belonged to no RBAC group, or team, on that day. The day is a UTC day, not your local one.

Don't add this row to the named-team rows to reach an organization total. Users in several groups count in full in each group's row, so those rows overlap; query without `group_by[]` for the real total. Also note that `rbac_group_id` is not populated at all when it isn't in `group_by[]`, so null carries the "unassigned" meaning only in a grouped query.